**Q: Nobody watches our weekend scheduled runs. What happens on self-hosted Claude Managed Agents if the agent wants approval or asks a question?**

The run can stop and wait for a person. A wait for approval can hold a worker for an hour, even though no one is around to respond.

Prevent it in two places when you set up the scheduled deployment (the agent that your server runs at set times). First, give the agent tools that need no approval. Second, use the run's first message to say that nobody is there to answer questions. For example, end the message with: "This is an unattended weekend run, and nobody is available to answer questions."